Inside disposable containers, Sofia tests teardown scripts, and many of her commands wrap a deletion in a one-line script handed to a shell. Claude Code looks inside those one-liners for deletions of critical locations, which she does not need in a container she is about to discard.

Setting `CLAUDE_CODE_DISABLE_INLINE_SHELL_RM_PROMPT` to `1` stops Claude Code from reading scripts passed to a shell with `-c`, such as `bash -c 'rm -rf ~'`, for critical-path removals. It requires Claude Code v2.1.288 or later and must be set in the environment that launches Claude Code, since a copy delivered through a settings `env` block is ignored.

```bash
export CLAUDE_CODE_DISABLE_INLINE_SHELL_RM_PROMPT="1"
claude
```

Some checking remains. Claude Code still checks the shell variable and positional parameter targets in those scripts, and the other critical-path checks keep running.